**Q: Claude already made my Level A, B and C handouts. Now I need a fourth for English learners. Do I have to explain all my rules again?**

Not within the same conversation. Your rules for each version are already stated, and Claude Opus 5.5 keeps to them while adding the new version, so a one-line follow-up in Claude Cowork is enough. Describe only how the new handout differs from an existing one:

```
Add a Level A-EL version: same as Level A, with a glossary box of the five key terms in both English and Spanish, and one labeled-diagram question instead of question 3.
```

Here Level A is the below-grade handout, and A-EL builds on it with the bilingual glossary.